# Troubleshooting: an MCP server behaves differently as a custom connector in Claude

Claude can reach an MCP server as a directory connector (reviewed by Anthropic and listed in its directory) or as a custom connector (added by URL). Transport, authentication and the underlying MCP infrastructure are identical for both, so the symptoms below come from feature differences between the two kinds.

**The MCP App's views are missing device features.**
This is expected for a custom connector. The runtime is the same, but an MCP App's views can lose some device features there, and developers should plan for it.

**Files are not transferred.**
Custom connectors have no file transfers. For a directory connector, confirm two things: that file transfers are available where you are testing, and that the listing meets the file transfer requirements.

**Users see a confirmation modal when opening an external link.**
A custom connector has no way to allowlist link destinations, so it can't use an allowlist to remove the prompt. A directory connector can allowlist destinations, and users then skip the modal for those links.

**A website embedded in the MCP App doesn't load.**
The cause depends on the connector type:

- For a directory connector, two conditions must both hold. The listing has to carry the Verified label, and it has to allow the website's origin.
- For a custom connector, embedded websites, where available, load only after the person allows them in a conversation. Check whether the user has done so.

Before debugging further, establish which kind of connector the affected user has, because a developer can distribute a server both ways.